**Q: Default PIA template in the privacy-legal plugin: what sections?**

An executive summary comes first, then seven numbered sections. This is the default Privacy Impact Assessment (PIA) layout in the pia-generation skill of Anthropic's claude-for-legal repository, which Claude falls back on when the plugin's config holds no structure captured from the team's own seed PIA:

```markdown
## Executive summary
## 1. Description of processing
## 2. Lawful basis
## 3. Data flow
## 4. Privacy policy consistency
## 5. Risks and mitigations
## 6. Data subject rights
## 7. Recommendation
```

Above them sit a work-product header, the title with the feature or product name, and lines for the preparer, date, status (DRAFT / APPROVED), product owner and privacy reviewer.